Consider a batch of long code refactors where generation time is the bottleneck and the team does not want a different model. Claude Platform can run that same model on a quicker inference setup, producing up to 2.5 times as many output tokens each second as standard speed, with capabilities and intelligence untouched. The cost is premium pricing, and the developer has to choose it deliberately. This option is called fast mode, and it is offered only for supported models such as Claude Opus 5.5.